**Why an edit to an organization-wide skill in Claude hasn't reached everyone**

A lab member changes the quality control thresholds in a Claude Science pipeline skill that an Owner earlier added for the whole organization, yet colleagues don't have the change. On Team and Enterprise plans this is expected: edits made after a skill or plugin was published stay out of the organization-wide copy until its author publishes it another time. The fix is for that member to publish again.